# Questions and Answers: How Failures Surface in a Zoom Meeting SDK Bot

These answers draw on the Meeting SDK Bot (Linux) guide in the partner-built Zoom plugin, found in the anthropics/knowledge-work-plugins repository.

**Which join errors should end the attempt?**
The guide marks two with ABORT. One is `MEETING_FAIL_INCORRECT_MEETING_NUMBER`, a configuration error caused by a wrong meeting ID. The other is `MEETING_FAIL_INVALID_TOKEN`, raised when the OBF ("on behalf of") token that the bot joins with is invalid or has expired; the bot needs a new token.

**How does the sample recording class report trouble?**
The guide tells developers to manage the recording lifecycle explicitly and to think of raw recording as a capability switch plus media subscriptions. Its `RecordingSession` class offers `start()` and `stop()`, and `start()` throws a `std::runtime_error` whose message names the step that failed:

| Message | Cause |
|---|---|
| `recording_controller_unavailable` | `GetMeetingRecordingController()` returned null |
| `raw_recording_not_permitted` | `CanStartRawRecording()` did not return `SDKERR_SUCCESS` |
| `start_raw_recording_failed` | `StartRawRecording()` did not return `SDKERR_SUCCESS` |

**How is a failed video subscription detected?**
In Step 4 of the guide, the subscription call returns an `SDKError`, and the code compares it with `SDKERR_SUCCESS`. The object passed in is an `IZoomSDKVideoRawDataDelegate`, the delegate through which video frames reach the bot:

```cpp
IZoomSDKVideoRawDataDelegate* videoDelegate = new MyVideoDelegate();
SDKError videoErr = meetingService->GetMeetingVideoController()
    ->GetMeetingVideoHelper()
    ->subscribe(videoDelegate);

if (videoErr != SDKERR_SUCCESS) {
    cerr << "[VIDEO] Subscribe failed: " << videoErr << endl;
}
```

Here the failure is logged to `cerr` and no exception is thrown.